A session-local override, in the Claude Managed Agents beta, is a change to `agent.tools` or `agent.mcp_servers` sent through UpdateSession (`POST /v1/sessions/{session_id}`). It alters the tools or MCP servers for the one session named in the path and applies nowhere else. The update has a precondition: the session must be `idle`. Editing the saved agent configuration itself is a different operation, UpdateAgent, at `POST /v1/agents/{agent_id}`. In Python and TypeScript the override is sent with `client.beta.sessions.update`.